If your product charges some Claude API usage to customers' own Claude organizations and also sends work in batches, the batched work stays on your bill. Leave `billing_policy` off those requests, or give `bill_to` the value `self`, and your organization is charged in the ordinary way. The reason is a limit of Linked billing (beta), which lets you pick per request whether you or a linked customer pays: Message Batches is not an endpoint that can bill a customer.